**Q: Pager unreachable: does the oncall-kit example's fallback still wake people overnight?**

Not reliably, and the policy admits it. When no pager is reachable, the fictional webshop ONCALL.md in anthropics/oncall-kit falls back to @-mentioning @eng-escalation in `#checkout-oncall`. It records an accepted limitation: @-mentions don't penetrate Do Not Disturb, so this is business-hours-grade coverage, chosen knowingly. A separate out-of-band path covers the case where Slack itself is down. That path is the pager's own incident notes plus the bridge line listed in the incident-response handbook, a decision the example dates to 2026-06-02.